Extensions to the Model Context Protocol (MCP) 2026-07-28 can define their own keys in `_meta`, the field that clients and servers use to attach metadata to their interactions. Official extensions add theirs under the `io.modelcontextprotocol/` prefix. Third-party extensions use their own vendor prefix instead. In both cases, the extension's documentation is where the keys are specified.